**`bfs` and `ugrep` in Claude Code native builds**

`bfs` and `ugrep` are the embedded search programs that took the place of the `Glob` and `Grep` tools in Claude Code 2.1.117. They are available through the Bash tool, which Anthropic's changelog says gives faster searches without a separate tool round-trip. The replacement applied only to native builds on macOS and Linux. Windows builds and builds installed through npm were left unchanged.